A game studio's internal tool has two modes. In one, a programmer chats with Claude Fable 5.2 while editing gameplay scripts. In the other, an agent works overnight, alone, tracking down a difficult physics bug. Both use identical settings, and programmers complain about waiting during chat.

Each mode calls for its own effort level, the setting that controls how much the model thinks and how long a turn lasts. On Claude Fable 5.2, `medium` suits interactive coding, chat, and everyday knowledge work. The `high` level suits hard coding, research, agentic work, and long unattended runs, and its turns take noticeably longer to finish than turns at `medium`.

The studio sets `effort` to `medium` for the editor chat, where someone is waiting on each reply. The overnight bug hunt stays at `high`, which is also the Claude API default for Claude Fable 5.2. The studio's own evals should confirm both choices.